**Q: Does Zoom's UI Toolkit use the same key and secret variables as the Video SDK? That's how I've set up my `.env`.**

It does, going by the environment variables hub in the Zoom plugin, a partner-built Claude plugin in the anthropics/knowledge-work-plugins repository. The hub, a map of common `.env` keys across Zoom products, lists one pair for both the Video SDK and the UI Toolkit:

```
ZOOM_VIDEO_SDK_KEY=your_video_sdk_key
ZOOM_VIDEO_SDK_SECRET=your_video_sdk_secret
```

Both values are found in Zoom Marketplace under the Video SDK app credentials. Keep them distinct from `ZOOM_SDK_KEY` and `ZOOM_SDK_SECRET`, which the hub lists separately for the Meeting SDK or SDK-based products.